The policy gap check in Reg Monitor, a Claude Managed Agent template from Anthropic's claude-for-legal repository, compares new regulatory text with the deploying team's policy library using heuristics. Its README calls it a first pass, not a legal assessment of applicability. When the check reports a "gap", that result is a lead for a lawyer to evaluate. When it reports "aligned", the result does not certify compliance.